**Declaring bash or the text editor in a Claude API request**

To give Claude the bash tool or the text editor tool, a developer adds an entry to `tools` that identifies the tool through a date-versioned `type`. Which other fields the entry can hold depends on the particular tool, since each has its own accepted set. Tools declared in this manner are known as Anthropic-schema client tools.